**Q: I'm building a state machine off Managed Agents webhooks and assuming they arrive in the order things happened. Safe?**

No, delivery order isn't guaranteed to match occurrence order. You might receive `session.status_idled` ahead of `session.outcome_evaluation_ended`, and for a single resource the `.deleted` event can land before its `.archived` event. A state machine that advances by arrival sequence can end up wrong, for example by marking a deleted vault as merely archived.

Treat each webhook as a prompt to look, then set your state from the resource you fetch. For a session in the Python SDK, that is `client.beta.sessions.retrieve(data.session_id)`, where `data` is `event.data`. A `.deleted` event leaves no object to fetch, so treat that event itself as final.